At a farm-equipment cooperative, members meet in video sessions that a volunteer named Grace built on Zoom's Video SDK, and the treasurer has asked her for whatever report Zoom offers on the phone side of things. The Zoom Video SDK API includes an operation that gets the telephone report. It is a GET request, its operation ID is `vsdkReportTelephone`, and the full address on the base URL is:

```
GET https://api.zoom.us/v2/videosdk/report/telephone
```

The partner-built Zoom plugin in anthropics/knowledge-work-plugins lists it under the Video SDK Reports tag of its Video SDK endpoint inventory, next to the cloud recording, daily, operation logs and webhook logs operations. Before Grace calls it, she reads the plugin's `authentication.md` for authentication details and checks the API Hub operation page for the exact scopes.